# Practice problems: Agent Skills at runtime

Each problem concerns an Agent Skill, a directory with a `SKILL.md` file and supporting files that Claude uses inside a code execution environment.

**Problem 1.** A Skill will be called through the Claude API, and its script downloads a library on first use. What happens, and what should the author do?

*Answer.* The download cannot succeed. On the Claude API, a Skill has neither network access nor runtime package installation. The author names each required package in `SKILL.md` and checks the code execution tool documentation to see that it is available.

**Problem 2.** Would the same install step be possible on claude.ai?

*Answer.* Yes, if the package comes from npm or PyPI. Skills on claude.ai can install from those registries and can pull from GitHub repositories. These abilities belong to that platform and do not carry over to the Claude API.

**Problem 3.** In `bigquery-skill/`, `SKILL.md` is an overview linking to `reference/finance.md` (revenue metrics), `reference/sales.md` (pipeline data), and `reference/product.md` (usage analytics). A user asks about revenue. Which files consume tokens?

*Answer.* `SKILL.md` and `finance.md`. Claude follows the overview's pointer and reads that one reference file through bash. The sales and product files stay on disk and cost zero context tokens.

**Problem 4.** An instruction reads only "`analyze_form.py`". What is missing?

*Answer.* The intent. "Run `analyze_form.py` to extract fields" asks for execution, while "See `analyze_form.py` for the extraction algorithm" asks Claude to read it as reference.

**Problem 5.** A Skill tells Claude to write fresh validation code on every request. What is the better design?

*Answer.* Validation is deterministic, so the author should ship a script such as `validate_form.py`.